C# developers who work with the MCP open standard can find helpers for it in Anthropic's C# SDK. These MCP helpers form a distinct package among the seven in the anthropics/anthropic-sdk-csharp repository, alongside the core Anthropic package and five provider packages. The helper package, whose releases are tracked in an individual changelog, is named Anthropic.Mcp.